# Troubleshooting: Enterprise Frontier Safeguards setup is blocked

These entries cover Enterprise Frontier Safeguards (EFS, in beta) on Claude Models on Google Cloud (Anthropic managed), configured in the Claude Console.

**The Programs page has no Accept terms button.** On platform.claude.com/settings/programs, the button normally sits on the **Enterprise Frontier Safeguards** card. Click **Open Verification Portal** and use **Accept terms** there instead. The portal may have you confirm the program requirements first.

**The portal card says Apply.** Your company needs to apply for EFS.

**The portal card says View.** Your company has applied already. If **Finish setup** appears on the application's page, clicking it takes you to the terms. If not, wait for the decision.

**The Enterprise Frontier Safeguards card can't be selected for a workspace.** Verify that your bucket passed **Test setup**. When it has passed and the card remains unavailable, contact your Anthropic account team. If this happens during workspace creation and your organization has a Legacy Zero Data Retention (ZDR) arrangement, don't create the workspace.

**The save fails.** Check **Safety Case and Transcript storage**. A bucket is mandatory there, and it should be the same one chosen under **Sealed Safety Data storage**. Once saved, the setting can't be cleared for as long as the workspace is on EFS.

**Safety Case and Transcript storage isn't on the page.** Hold off on saving and contact your account team.

**The Claude Console refuses the bucket.** Speak to your account team before you connect another one.

**A storage destination can't be deleted.** This is expected after a workspace has used the bucket, which ties it to the organization. Regard that tie as permanent, and ask your account team first if you want to move to another bucket.